The MCP server for a museum's collection catalog lives at `catalog.internal`, port 8443, and the developer is used to pasting its full URL, path included, into other tools. Now Claude should reach it through the Claude Enterprise MCP tunnel stack, and the developer wonders what to write and whether anything is preset.

The destination goes in `routes`, a field of `mcp-proxy`, the stack's proxy. Nothing is preset: `routes` has no default and is the one required field. It is a map in which each key is a route name and each value has the form `scheme://host:port`. The path must be left off.

```yaml
routes:
  catalog: https://catalog.internal:8443
upstream:
  tls:
    ca_file: /etc/museum-ca/bundle.pem
```

Because this route is `https://`, it also needs either `upstream.tls.ca_file`, with that CA bundle mounted in the proxy's container, or `upstream.tls.include_system_cas: true`.